**CA certificate and server certificate: two owners of the work**

The CA certificate and the server certificate carry different duties in MCP tunnels on Claude Platform, the research preview that connects a workspace to private Model Context Protocol (MCP) servers. Anthropic validates your CA certificate before making a connection to your proxy, the routing component in your network. The server certificate is yours to look after: your organization manages it and has to renew it before it expires.